**Anything the Claude Messages API takes, `count_tokens` takes too, right? I'm about to put a counting step in front of every call.**

Not quite, so plan for exceptions. The `messages/count_tokens` endpoint answers with an `invalid_request_error` when a request includes server tools such as web search, web fetch, code execution or tool search. The advisor tool is the only server tool it accepts. The MCP connector triggers the same error, as do `image` or `document` blocks with a `url` or `file` source. The Messages API accepts all of these. For requests that use server tools or MCP servers, skip the counting step and read the `usage` object in the Messages API response, which reports the tokens used.